**Checking a brokerage account from a chat**

Marisol teaches high school chemistry and keeps her investments in a brokerage account at Questrade. She already uses Claude to plan lessons, and she wonders whether she can ask about her holdings in the same place.

The Claude marketplace lists a plugin called Questrade that does this job. It connects Claude to a user's Questrade brokerage account, and its listing names three purposes: checking the portfolio, getting real-time market data, and exploring trades. Marisol's question about what she owns falls under the first purpose. A question about current market figures falls under the second, and thinking through a possible purchase falls under the third.

To start, she opens the listing at https://claude.com/marketplace/plugins/questrade and selects "Add to Claude," which opens in a new tab.